**The policy or profile for migrating a Claude Desktop fleet**

The policy or profile that carries an organization's Claude settings is what an administrator updates to migrate Claude Desktop computers from a cloud provider to Claude Enterprise. Its form depends on the platform:

- **Windows:** an `HKEY_LOCAL_MACHINE` policy, not `HKEY_CURRENT_USER`.
- **macOS:** a configuration profile.
- **Linux**, where Claude Desktop is in beta: the root-owned file `/etc/claude-desktop/managed-settings.json`.